**Dispatch combined with computer use**

Dispatch, a feature for assigning Claude tasks from a phone that has since been retired in Claude Cowork, became more helpful with computer use, Anthropic said, because Claude could then operate the computer on the user's behalf while they were away. Anthropic offered three examples: creating a morning briefing while the user is on the train; making changes in an IDE, running tests and putting up a PR (pull request); and keeping a 3D printing project moving according to the initial plan.